The tag `<medical_guidance>` wraps what Anthropic calls a medication dosing block: system prompt instructions that have Claude take a child's over-the-counter dose from the product's label instead of from memory. Any Claude API application that people might ask about medicine doses should include one. The wording differs by model, so an application calling Claude Sonnet 4.6 uses the Claude Sonnet 4.6 text and one calling Claude Haiku 5.5 uses the Claude Haiku 5.5 text. Copy the matching version exactly as written, without paraphrasing it.